**AWS shop. Three ways to reach Claude. Which one has unbuffered tool input streaming?**

All three do. Anthropic calls the feature fine-grained tool streaming, and it is available through the Messages API on Amazon Bedrock, on Amazon Bedrock (bedrock-runtime), and on Claude Platform on AWS. Each one covers all Claude models for this feature, and its status on each is stable.

To use it, put `eager_input_streaming` set to `true` on the user-defined tools that need it and make the request a streaming one. The API then forwards the tool's input as Claude produces it, without buffering or validating the JSON. That shortens the wait for the first fragment of a large parameter such as a document or code block.